**Can I commit the stuff Product Tracking Skills produces to the same repo as my app? I think it writes everything to one folder.**

You have that right. The Product Tracking Skills plugin, listed in the Claude plugin marketplace, stores all of its artifacts in a single directory named `.telemetry/`. The reason given for that arrangement is version control: the artifacts can be versioned alongside your code. When you want to find what the plugin's skills have produced for your product, `.telemetry/` is the place to look, and it is the directory to include when you commit those artifacts with the rest of the project.